A design studio is bringing on two new hires and an outside client in the same week. Its manager, Leila, asks whether connecting Vani to Claude covers only drawing, or whether it also deals with people and sharing.

The Vani by Zoho plugin for Claude lists nine tools for Spaces, teams, members and sharing. A Space is the place in Vani where diagrams, text and boards take shape, and four tool names concern it: `createSpace`, `createSpaceMembers`, `createSpaceRequest` and `acceptSpaceRequest`. Three concern teams: `createTeamMember`, `createTeamRequest` and `acceptTeamRequest`. The remaining two are `createEditionMember` and `createExternalShare`.

Going by the names, Leila would look to the member and request tools for her new hires and to `createExternalShare` for the client. The Claude marketplace listing supplies the names alone, without describing each tool's inputs, and it counts managing Spaces among the plugin's purposes.